The `script` of the Amazon Bedrock job example for Claude Code GitLab CI/CD (beta) has two commands. It first starts an optional GitLab MCP server, if the setup provides one, and then runs `claude`. The prompt takes its task from `AI_FLOW_INPUT`, with a default asking Claude to implement the requested changes and open a merge request (MR).

```yaml
  script:
    - /bin/gitlab-mcp-server || true
    - >
      claude
      -p "Task: ${AI_FLOW_INPUT:-'Implement the requested changes and open an MR'}"
      --permission-mode acceptEdits
      --allowedTools "Bash Read Edit Write mcp__gitlab"
      --debug
```